Karim writes deployment scripts for a food delivery startup. His request for a new support-team area names the company's own storage in two separate settings. It fails with HTTP 400, and he can't tell which of the two was the problem.

The error tells him. The Claude API's beta Create Workspace endpoint (`POST /v1/organizations/workspaces`) returned `storage_not_attachable` in `error.details.error_code`, meaning the External Storage can't be attached to a particular setting. The error's `field` names that setting, and its `message` says why the attachment isn't possible.

A Workspace's storage settings are `safeguards_storage` and `transcripts_storage`, both inside `inference_data_privacy`, which requires `efs-2026-10-01` in the `anthropic-beta` header. Karim should have his script print `field` and `message` whenever it sees `storage_not_attachable`, so that he knows both the setting and the reason.